**When leaving history untouched is the wrong choice**

Applications using preserved thinking models on the Claude API, for example Claude Haiku 5.5, normally leave earlier messages alone so that later thinking stays valid. Safety and privacy override that rule. Text that must be deleted, such as a secret or personal data, has to come out of its original message and out of every repeat in other messages or summaries. One place it can appear is the API-written summary of older turns. In that case, begin from your own summary and delete the compaction block.